**Q: I've been treating a refusal as plain text where Claude says no, and I only handle it in my single-request code. Is there more to it?**

There is. On Claude Platform, a refusal response has its own defined fields, listed on the "Refusal responses" page of the refusals and fallback reference. Build your handling on those fields.

That page also answers two questions that your current code skips. One is timing: when the refusal arrives. The other is how a refusal shows in four settings, namely batches, threads, compaction, and Managed Agents. If your application uses any of those four, read how the refusal appears there before you reuse the logic from your single-request path.